**Tool output in my Compliance API session transcripts gets cut off, and files that aren't text don't show up. Bug?**

Both are expected. In the Claude Enterprise Compliance API, local transcripts (sessions on users' machines) and remote transcripts (sessions in the cloud) truncate each tool input to 10,000 bytes by default. Each text entry in a tool result has the same 10,000-byte default. Up to about 1 MiB is available on request.

File contents reach a transcript through its tool calls, and only as text. The two families treat other content differently: a local session transcript shows a placeholder for it, while a remote session transcript omits it.